**Q: What does Claude Tag actually do for a weekly status? If it's just summarizing chat, I don't see the point.**

It covers more than the chat. Most of a weekly status is already written down in two places: the decisions sit in the week's channel threads, and the open items sit in the tracker. The labor is collecting both and checking the threads against the tracker. A Claude Tag weekly status routine, meaning a scheduled task set up in the team's channel with the tracker connected, takes on that gathering and cross-checking. Claude posts the result as a draft in the channel. Before forwarding it, still open the ticket behind each item listed as open and confirm its state.